An SDK version that is incompatible with the Zoom service and a network connection problem each have their own authentication code in the Zoom Meeting SDK for Windows, according to the Zoom plugin in Anthropic's knowledge-work-plugins repository. The version mismatch, resolved by moving to the latest SDK, comes back as 16, `AUTHRET_CLIENT_INCOMPATIBLE`. The network problem, where firewall, proxy settings and the internet connection need inspection, comes back as 4, `AUTHRET_NETWORKISSUE`.